The AI Fraud Analyst from Inscribe is a Claude-powered agent for financial institutions. It detects fraud in images and PDFs, verifies applicant details through KYC (know your customer) and KYB (know your business) checks, uncovers risky transactions, and provides auditable risk reports in approximately 90 seconds. Anthropic's guide "Building effective AI agents" says this enables institutions to expand access to creditworthy but underserved populations, including thin-file, unbanked and credit-invisible individuals.